**Working with a large body of information in Claude**

A user on a paid Claude plan who has a lot of material and wants to conserve context space benefits when just the pertinent pieces enter the context window instead of everything. Loading content selectively in this way lets Claude handle more information overall. The technique is called retrieval-augmented generation, abbreviated RAG, and the Claude feature that uses it is projects.